**Paying part of a bill and telling the vendor why**

An owner who pays only part of an invoice needs a record of the split and an explanation for the vendor. Claude's instructions for this case, called a short pay, are to log both the paid amount and the held amount, read the shared voice profile at `../../../shared/voice-profile.md`, and then draft a vendor note that gives the invoice number and the specific line at issue. That draft waits for approval. The procedure is part of the ap-processor skill in Anthropic's Small Business plugin.